Factor order in multiplication is a convention, and a picture of dots cannot carry it. That is why "Which expression matches the picture?" leaves the answer unsettled, while "Which expression shows the number of groups times the size of each group?" is decided once figure and question are read together. Anthropic's `k12-check-for-understanding` skill uses this pair to tell Claude that the stem must supply what a picture cannot say. It also asks that figures be described in words, so an image is "4 groups of 3 dots each" and not "dice".